**Is Resumable Messages ZDR-eligible? And if so, does that settle retention for whichever Claude model I pick?**

Yes to the first question, no to the second. Resumable Messages, the beta feature that lets Claude finish one assistant turn across several requests with a resumption token, are eligible for zero data retention (ZDR).

That eligibility describes the feature and doesn't override the model. If a model has its own data retention requirements, those still apply when you use it with Resumable Messages. Check two things separately: the feature, which is eligible, and the retention requirements of the specific Claude model you call.